**Speeding up an agent team with a single sentence**

To push a lead-and-helpers team toward finishing sooner, a developer can leave the stock prompts alone except for one addition: a closing sentence stating that time matters, attached to the task prompt and repeated in each helper's brief. Agents read it alongside a running clock line like `[elapsed 252s]`, which shows how long the team has worked. The Claude Cookbook recipe "Multi-agent teams under latency pressure and budgets" (Python, default model `claude-fable-5-1`) calls this approach latency pressure. Results may differ on Claude Opus 5 and earlier models, where testing is incomplete.